Many nonprofits would like to do more with AI, according to Anthropic, but some lack the resources or support needed to realize its benefits alone. Amplifying the work those nonprofits already do, and preparing the next generation of talent to use AI for the greater good, are the stated aims of Claude Corps, the Anthropic program that places AI-trained fellows in such organizations.